**Do certificate renewals need the credential from setup?**

An engineer whose Docker Compose install of a Claude Enterprise MCP tunnel has just passed setup might keep the credential pasted at the setup prompt, expecting renewals to ask for it. They won't, and the running install won't either. That credential is the setup token, used with the **Setup token** certificate option. As long as it is neither revoked nor expired, its holder is able to add or revoke a certificate authority (CA) on the tunnel. Have it revoked immediately after setup succeeds.